PKCE (Proof Key for Code Exchange, RFC 7636, pronounced "pixy") is required for public clients in Zoom OAuth, according to the zoom-oauth skill in the partner-built Zoom plugin (anthropics/knowledge-work-plugins). A public client is one that cannot keep secrets, and the skill names mobile apps and single-page apps (SPAs) as such clients. What PKCE does for them is prevent authorization code interception.